# Code review: a half-finished MCP connector migration

This pull request moves a Messages API request that uses Claude's beta MCP connector (remote Model Context Protocol servers, no separate client) from the deprecated `mcp-client-2025-04-04` header to `mcp-client-2025-11-20`. The header was changed, but the JSON body still contains this:

```json
{
  "mcp_servers": [
    {
      "type": "url",
      "url": "https://mcp.example.com/sse",
      "name": "example-mcp",
      "authorization_token": "YOUR_TOKEN",
      "tool_configuration": {
        "enabled": false
      }
    }
  ]
}
```

**Comment 1: deprecated field.** `tool_configuration` belongs to the old version. Remove it so the server entry holds just `type`, `url`, `name` and `authorization_token`.

**Comment 2: no toolset.** Each request needs an MCPToolset in `tools` that matches the server, with `mcp_server_name` equal to `example-mcp`.

**Comment 3: preserve the disabled state.** The replacement for `tool_configuration.enabled` is `default_config.enabled`. Since the old value was `false`, add:

```json
{
  "tools": [
    {
      "type": "mcp_toolset",
      "mcp_server_name": "example-mcp",
      "default_config": {
        "enabled": false
      }
    }
  ]
}
```

Leaving `default_config` out would change the meaning. A toolset with no `default_config` and no `configs` is the equivalent of an old server with no `tool_configuration`, which had all tools enabled.

**Comment 4: if some tools are wanted later.** Keep `default_config.enabled: false` and add a `configs` object such as `{"tool1": {"enabled": true}, "tool2": {"enabled": true}}`. That pairing is what replaces the old `allowed_tools` array.

**Comment 5: token lifecycle.** Should this server use OAuth, the application is responsible for getting and refreshing the access token that goes in `authorization_token`, so confirm that refresh logic exists.